**Exit at startup versus running without the policy**

Claude Code sessions that all exit at startup and tell the user to contact an administrator can be hitting a read failure such as an I/O error on a managed source. Sessions that instead launch without a source's policies, with the failure logged in `/status` and `claude doctor` and printed to stderr under `-p`, were denied the read by the operating system, a root-only file being one example. Both outcomes apply when no admin source supplies a policy and a managed settings file, drop-in file, MDM profile or `managed-settings.d/` directory exists but can't be read.